**`GET /v1/organizations/analytics/summaries`**

Get Activity Summaries is an endpoint in the Claude platform's beta organization Analytics API. It returns activity summaries for the whole organization over a date range. Each per-day entry in its response is described by the `BetaAnalyticsSingleDayActivitySummary` object. Its scope is organization-wide, unlike endpoints such as `/v1/organizations/analytics/users`, which report on a single given day.

```
GET /v1/organizations/analytics/summaries
```